**Writing a validator for outgoing Claude API payloads. What should it check around a system-role item in `messages`?**

Check both neighbors of each `{"role": "system", ...}` entry, which the Claude API treats as a mid-conversation system message.

- **Before it:** there must be a user message, or an `assistant` message that ends in server-tool use. It cannot be `messages[0]`.
- **After it:** there must be either nothing, because it closes the list, or an `assistant` turn.

The second rule means that your validator should flag a user message sitting directly after the system entry. The sequences user, system and user, system, assistant both pass. Correct placement isn't sufficient alone: the model must support these messages, or the request returns a 400.